# How to start an agent session from Anthropic Terraform provider outputs

The Anthropic Terraform provider has no resource for sessions. Terraform manages the things a session depends on, such as the agent, and you create the session outside Terraform, for example with an SDK. Terraform outputs, the named values that a configuration exposes after an apply, carry the information across.

**1. Output the required values.** Every session needs two: the agent's `id` and the `environment_id`.

**2. Output the optional values you use.** A session can additionally name the agent's `version`, the `vault_ids`, and memory stores to mount, which go in `resources`.

**3. Consider emitting the full body.** Instead of assembling the values by hand, follow the `managed-agents/coding-agent` example in the `anthropics/terraform-provider-anthropic` GitHub repository, found under `examples/`. It renders the entire session request as one output named `session_request`.

**4. Print the body and use it.** With that output defined, run:

```bash
terraform output -raw session_request
```

The printed text is a request body that you can hand to the SDK's method for creating a session.

**When the sessions should recur.** If the goal is to start sessions on a timetable, use a scheduled deployment instead. Outputs suit the case where your own code decides when a session begins, and the scheduled deployment covers the case where a schedule decides.